**Q: With Claude in Slack, a channel's setting always overrides the workspace's, right? So if I give a channel instructions, the workspace instructions go away?**

That isn't how it works. In Claude Tag (Claude as a Slack teammate, configurable through the beta Claude Tag API for Claude Enterprise organizations), no single rule covers everything. Every setting has an inheritance rule of its own.

Two settings show the difference. For whether Claude is on, the channel can differ from its workspace: Claude can be turned on in one channel while the workspace keeps it off. Instructions behave additively. If the workspace stores "Keep answers brief." and the channel stores "Answer in the language of the question.", the channel's text adds to the workspace's.